Two siblings share the books for their family's landscaping business. Ana lives in Ohio and subscribes to Claude's Max plan; her brother Luis lives in Lisbon. Both would like an assistant that can pay for small orders once they sign off, and they ask which of them qualifies.

Paying with Link, Stripe's digital wallet, in Claude Duet comes with three conditions. The user needs a Pro, Max, or Ultra plan. The feature is available in the US. It also takes a US payment method. Ana is on an eligible plan and in the US, so she qualifies as long as the payment method she uses is a US one. Luis falls outside the stated availability, which covers the US. These terms come from the Claude changelog entry of October 21, 2026, which announced the feature as a beta.